An hour before a donor meeting, a food bank director named Samuel flips through the slides Claude made from his annual report and finds a marked blank where the volunteer hours should be. The report never included that number.

The gap is deliberate. When a fact or figure isn't in the material you supply, Claude Slides is designed so that Claude either asks you for it or leaves a visible placeholder on the slide and mentions it in its reply. Samuel can read that reply to see what was missing, find the figure, and give it to Claude or type it in himself.

Filling the placeholder doesn't finish the job. Always review the deck and check the details: look at the places where Claude made an assumption, and compare the figures with your source material before you present.